A food bank's volunteer coordinator asks why one warehouse channel uses a particular model. The charity's developer starts writing code to compare the channel, its workspace and the defaults by hand.

No comparison is needed. In the Claude Tag API (beta, for Claude Enterprise organizations only), every channel and workspace object holds `sources` (`Sources` in C# and Go), naming the level behind each setting's value. For all settings but instructions, the answer depends on the read:

- **Stored values (the default read):** a set value points to the channel or workspace itself, and an unset one has `null`.
- **What applies (`include_inherited=true`):** a set value points to whichever level sets it, and an unset one has `{"type": "default"}`.

For the coordinator's question, the second read is the right one, because the model may come from a broader level.